Full ROI within the first three months of using Claude came from higher productivity, faster speed-to-market and lower agency costs, according to the head of one company's Data and AI transformation team. She also reported that some use cases, though not all, saw productivity go up by 100%. The claim belongs to Olga Pirog of IG Group and is quoted in Anthropic's case study.